DataHub Skills is a plugin listed in the Claude marketplace at claude.com/marketplace/plugins/datahub-skills. Its listing describes it as a "DataHub development and interaction toolkit" and names seven areas that its skills cover: connector planning, PR review, catalog search, metadata enrichment, lineage tracing, data quality management and connection setup. The marketplace page offers an "Add to Claude" button for the plugin.